**Q: Say 100 eval cases, 8 of which got rate-limited before producing output. Is my pass rate out of 100 or 92?**

A: Out of 92, until the harness is fixed. In an eval hill-climb of a Claude-powered app (`/claude-api hillclimb`), a case that errors before the model produces anything scorable is a harness/infra failure. Rate limits count, as do auth failures, timeouts and environment setup errors. Editing the content you're tuning can't move these cases, so repair the harness and leave the errored cases out of the denominator in the meantime. Watch for one variation: some harnesses record such a failure as a score of zero instead of an error, and those need a handling rule decided before you compare scores.